Seven states, fifteen GIFs, and a manifest linking the two: that is the makeup of the example character pack for the ESP32 desk pet in Anthropic's claude-desktop-buddy repository. The manifest is the part that says which GIFs belong to which of the pet's states. This pack features a frog and is named bufo.